`client.Messages.New()`, like most methods in the Anthropic Go SDK, is retried automatically for a defined set of failures: connection errors, timeouts, 408 Request Timeout, 409 Conflict, 429 Too Many Requests, and 5xx server errors. The default limit is two retries. Some create methods, such as `client.Beta.Agents.New()`, don't use this list and are retried in fewer cases.